**Q: Longtime Go developer, small detail I want right: does `OfSearchResult` get the struct by value or by address? And can the struct go into the message directly?**

It takes the address. In the Anthropic Go SDK, `OfSearchResult` is a field of `anthropic.ContentBlockParamUnion`, and it holds a pointer to the search result struct, written `&anthropic.SearchResultBlockParam{...}`. That struct describes text you retrieved and want Claude to cite. What you pass to `anthropic.NewUserMessage` as a content block is the union value that wraps the pointer.

```go
hit := &anthropic.SearchResultBlockParam{
    Source:    "https://docs.example.com/billing",
    Title:     "Billing",
    Content:   []anthropic.TextBlockParam{{Text: "Invoices are listed on the Billing page."}},
    Citations: anthropic.CitationsConfigParam{Enabled: anthropic.Bool(true)},
}

msg := anthropic.NewUserMessage(
    anthropic.ContentBlockParamUnion{OfSearchResult: hit},
    anthropic.NewTextBlock("Where are my invoices?"),
)
```

In this code `hit` is the pointer, while the `ContentBlockParamUnion` around it is passed by value.